**Q: First time running Anthropic's browser demo in Docker here. The containers seem to start, but I can't see the browser Claude is supposed to be controlling. What should I look at?**

The README for the Browser Automation Demo (`browser-use-demo` in the claude-quickstarts repository) gives three checks for a browser that isn't visible:

1. Check that port 6080 is accessible.
2. Try refreshing the NoVNC page.
3. Ensure that Docker has sufficient resources allocated.

In this demo, Playwright and Chromium run inside a Docker container on an XVFB virtual display. A VNC/NoVNC server in the same container provides visual access to that display, so the NoVNC page is where the browser should appear.